**Q: I'm new to Zoom's Cobrowse SDK and using the Zoom plugin for Claude. If I suspect the browser is behind my session problems, what does the plugin tell me to check?**

Two things. The browser compatibility troubleshooting page in the plugin's `cobrowse-sdk` skill advises validating your supported browser matrix, meaning the set of browsers that your integration is meant to work on. It also advises testing the privacy and cookie constraints that may affect cobrowse sessions. The page is short and names no specific browsers or settings; for more detail, it points to the official Features page and to Get Started.

The Zoom plugin is a partner-built Claude plugin for planning, building and debugging Zoom integrations. It is published in Anthropic's `knowledge-work-plugins` GitHub repository, under `partner-built/zoom-plugin`.